**Q: I'm a new LMS admin and I've been asked to get Claude for Education hooked into Canvas. I'm told step one is some kind of key. Where do I even make that?**

You are creating the Claude LTI Developer Key, the first stage of setting up the Claude LTI (an LTI 1.3 integration between Claude for Education and Canvas LMS). Sign in to Canvas as an administrator and open **Admin -> Developer Keys**. On that page, click "+ Developer Key," then choose "+ LTI Key." That opens the form where you enter the Claude LTI details such as the key name, URIs, privacy level and placements. The administrator sign-in is part of the step, so use your Canvas admin account.